**What object represents a custom tool's output in the Anthropic Java SDK for Managed Agents, and what do I fill in?**

The class is `BetaManagedAgentsUserCustomToolResultEventParams`, in the package `com.anthropic.models.beta.sessions.events`. It is the beta event that carries your tool's output back to a Claude Managed Agents session. Its builder takes two things: `.customToolUseId(...)`, which is the id of the `agent.custom_tool_use` event that requested the tool, and `.addTextContent(...)`, which is the output text.

```java
import com.anthropic.models.beta.sessions.events.BetaManagedAgentsUserCustomToolResultEventParams;

var result = BetaManagedAgentsUserCustomToolResultEventParams.builder()
    .customToolUseId("sevt_abc123") // the agent.custom_tool_use event's id
    .addTextContent("All 42 tests passed.")
    .build();
```

Look at the requesting event's `evaluated_permission` before building one. A call evaluated as `ask` needs a confirmation before the tool runs, and a call evaluated as `deny` never gets this event.